**We run a SaaS product on the Claude Agent SDK, and I was planning to invoice each customer the `total_cost_usd` from their runs. That's the real charge from Anthropic, right?**

No, and you shouldn't build invoices on it. In the Claude Agent SDK, both `total_cost_usd` and `costUSD` are estimates calculated on the client. They are not authoritative billing data, and they can differ from what you are actually charged.

Treat them as a development aid: they show roughly what an agent run costs, and they help with approximate budgeting. Don't use either field to bill end users, and don't wire them to anything that triggers a financial decision. Figures for those purposes need to come from your organization's authoritative billing data instead.